A champion program for Claude Cowork recruits department champions and equips them to drive adoption from inside each team. It is one of four training activities that Claude Academy lays out for rollout teams, alongside an enablement program, Anthropic courses, and the AI Fluency behaviors. The resource is titled "Establish champion program" on the "Set up and govern Cowork" page.